Knowing where each name lives makes the imports of a Rust MCP (Model Context Protocol) server easy to reproduce. In the MCP weather tutorial, `ToolRouter`, `schema_for_output` and `Parameters` come from modules under `handler::server`, and `stdio` comes from `transport`. `ErrorData`, `ServerHandler`, `ServiceExt`, `tool`, `tool_handler` and `tool_router` come from the crate root. All of these paths belong to the `rmcp` crate, and one statement imports them:

```rust
use rmcp::{ErrorData, ServerHandler, ServiceExt, handler::server::{router::tool::ToolRouter, tool::schema_for_output, wrapper::Parameters}, model::*, schemars::{self, JsonSchema}, tool, tool_handler, tool_router, transport::stdio};
```